A staff scientist has a promising idea for a screening project and suspects it rests on beliefs she has never tested. She wants them in the open before ordering reagents.

Phase 3 (Risk Analysis) of the complete workflow in the scientific-problem-selection skill, part of Anthropic's Bio-Research plugin, uses Skill 2 and takes about 3-5 days. It extracts all assumptions from the idea and categorizes each as biological or technical. Each is scored on risk from 1 to 5 and on time to test. The phase then identifies high-risk late-reading assumptions, those whose answer arrives late, designs go/no-go experiments and develops mitigation strategies.

She comes away with a 2-page Risk Assessment Matrix, a complete assumption analysis table, the top 3 high-risk assumptions with mitigation plans, go/no-go experiment designs and a revised timeline with decision points.